`$packageManagers` is a value for the Claude Desktop managed configuration key `allowedEgressHosts`, added in v20.3155.1 on 2026-12-24. It stands for GitHub and common package sites. It belongs in the `host` field of an object entry, meaning an entry with `host` and at least one limit (`surfaces` or `tools`). Written as a plain entry instead, it also limits the built-in browser to the sites on the list. Versions older than v20.3155.1 skip it.